Arjun curates a plugin catalog for his company, and several items in it point to code kept elsewhere, some on GitHub and one on GitLab. He had considered copying those plugins into the catalog's repository so that they would install with the rest. The company uses a third-party (3P) deployment of Claude Desktop.

The catalog is a plugin marketplace listed in `allowedPluginMarketplaces`. Claude Desktop v18.57950.1 (2026-12-08) changed automatic marketplaces there to also install plugins that they list from other repositories on github.com, gitlab.com, bitbucket.org or the marketplace's own host. One limit matters: for pinned and `url` marketplaces, this covers only plugins with a full commit SHA in `sha`. If Arjun's marketplace is pinned or of the `url` kind, he gives each outside plugin a full commit SHA in `sha`.